**Why editing a template question doesn't get around a blocked topic**

An admin at a logistics firm is building a usage report on the dispatch team's Claude sessions. He first thinks of writing his own question about whether people mention medical leave. His backup idea is to take a question from a ready-made template and reword it to ask the same thing.

Neither route is allowed in smart reports, the Claude Enterprise feature that analyzes how a team uses Claude. Custom questions can't address restricted topics, and medical leave falls under the health and medical category. The rule covers questions written from scratch and template questions that have been customized, and no setting disables it. He can still ask about the work itself, for example which repeated dispatch tasks might be worth packaging as a shared skill.